**Two side effects of a served-version change: the API pin and the cancelled wait**

A successful `POST /v1/organizations/plugins/{plugin_id}` in the Claude Enterprise Plugins API does two things beyond switching versions. First, the pin is set through the API. Saves in claude.ai then leave the served version alone until someone chooses a version in claude.ai or a publish into the plugin goes through, and the plugin remains pinned in both cases. Second, any wait is cancelled. A version that had been waiting for its content scan is kept in storage, and it is served only if someone chooses it.